A fitness-tracking app's backend team has a nightly report that prints which network ranges may reach its Claude Console organization. It runs on a Console Admin API key. The team now wants the same job to add a range, and wonders whether that key is the right credential.

For the IP allowlist endpoints of the Claude Admin API (beta), a Claude Console organization can read the list with any of these:

- An access token with the `org:admin` scope
- A Console Admin API key
- A personal key or service account key that isn't scoped to a workspace and whose linked account has the admin role

The existing key therefore suits the report. Replacing the list calls for an access token, so the step that adds a range should authenticate with an `org:admin` access token when it sends `POST /v1/organizations/ip_allowlist`.